A contributor who opens a pull request from a fork may find that the CI checks have not begun. The usual reason is that they are waiting for a maintainer to approve them. Any job that calls Claude is skipped for a fork pull request. Both behaviors are described in CONTRIBUTING.md for Claude Code Action, which lives on GitHub at anthropics/claude-code-action.